`betas` is an optional list of strings on `anthropic_beta_claude_tag_slack_channel`, the Anthropic Terraform provider's resource for a Claude Tag Slack channel. Its values go in the `anthropic-beta` header, in addition to `experimental-claude-tag-2026-10-21`, which is always sent, and the provider's own `betas`. A change to this list alone updates the resource in place. If the API stops accepting a value, correct the list and run:

```
terraform apply -refresh=false
```